**The shape of `sshConfigs`**

`sshConfigs`, which adds SSH connections to the Claude desktop app's environment selector, is an array of objects and is unset by default. Each object requires `id`, `name`, and `sshHost`, and may also include `sshPort` and `sshIdentityFile`. This example adds one connection named `Dev VM` that connects to `dev.example.com`:

```json
{
  "sshConfigs": [
    {
      "id": "dev-vm",
      "name": "Dev VM",
      "sshHost": "dev.example.com"
    }
  ]
}
```